To pay someone or ask for money through Claude, the Versine plugin supplies six tools in this area: `settle_up`, `settle_up_group`, `ask_to_settle`, `ask_to_settle_group`, `cancel_request` and `get_request_approval`. Two of them carry a `_group` suffix alongside a version without it. According to Versine's marketplace listing, Claude drafts the payment or request, and the user approves every payment in the Versine app.